**`::fromEnvironment()` on the Vertex client**

On `Anthropic\Vertex\Client`, the static `::fromEnvironment()` constructor is the way to create an instance. The resulting object is the Anthropic PHP SDK's client for the Google managed offering of Claude Models on Google Cloud. It should not be mixed up with `Anthropic\GoogleCloud\Client`, a separate beta class that covers the Anthropic managed offering.

```php
$client = \Anthropic\Vertex\Client::fromEnvironment();
```